**Stating Zapier cost up front in the build-connector skill**

The build-connector skill, from Anthropic's Small Business plugin, treats building a Zapier connection while mentioning nothing about cost as the bad pattern. Its good example gives the owner an estimated daily task count at their volume and the Zapier price tier that count falls into. The figures below are the skill's illustration:

```
This runs through Zapier — about 40 tasks a day at your volume, which is
their USD 30 tier. Fine if it's worth it, but worth knowing first.
```